`/commit-push-pr` is a slash command that ships in the Commit Commands plugin, whose directory name is `commit-commands`, inside Anthropic's GitHub repository anthropics/claude-plugins-official. Its definition lives in the Markdown file `plugins/commit-commands/commands/commit-push-pr.md`. The frontmatter at the top of that file gives the command a one-line description:

```
description: Commit, push, and open a PR
```

According to the plugin's README, it is a complete workflow command that commits, pushes, and creates a pull request in one step.